**Library exceptions in MCP tools**

A library exception is an error raised by the code library that an MCP (Model Context Protocol) tool uses to call an outside API. It appears when the API doesn't respond at all. In that case the tool has no response object, so an `if` statement that checks a status code has nothing to examine. In version 2 of the MCP Python SDK, this exception isn't a `ToolError`, the error type that carries a written message to Claude. Claude therefore receives only the tool's name and no reason for the failure:

```plaintext
Error executing tool find_available_rooms
```